The Gradle `implementation(...)` line below installs the Anthropic SDK for Java, the library that gives Java applications access to the Claude API:

```kotlin
implementation("com.anthropic:anthropic-java:3.27.0")
```

Its string has three parts separated by colons: the group ID `com.anthropic`, the artifact ID `anthropic-java` and the version. The version shown here is 3.27.0. The SDK requires Java 8 or later.